**Q: My understanding is that the first step of the morning-note skill in anthropics/financial-services looks at earnings, news and the wider market. Is that right, and what does the earnings part cover?**

Yes. Step 1, called Overnight Developments, tells Claude to scan the coverage universe (the stocks the analyst follows) in three categories: Earnings & Guidance, News & Events, and Market Context.

Under Earnings & Guidance, the skill lists three checks. The first is whether any coverage companies are reporting overnight or pre-market. The second is earnings surprises, meaning a beat or miss on revenue, EPS (earnings per share) or key metrics. The third is guidance changes, classed as raised, lowered or maintained.